# Translation Drill: Starting from JSON and Writing the Java

This drill gives a JSON fragment and asks for the Anthropic Java SDK expression that produces it. Every answer uses `from(...)` on `com.anthropic.core.JsonValue`, the most straightforward way to create a raw JSON value for a Claude API request. Cover the right column first.

| Target JSON | Java expression |
|---|---|
| `null` | `JsonValue.from(null)` |
| `true` | `JsonValue.from(true)` |
| `42` | `JsonValue.from(42)` |
| `"Hello World!"` | `JsonValue.from("Hello World!")` |
| `["Hello", "World"]` | `JsonValue.from(List.of("Hello", "World"))` |
| `{ "a": 1, "b": 2 }` | `JsonValue.from(Map.of("a", 1, "b", 2))` |
| `{ "a": [1, 2], "b": [3, 4] }` | `JsonValue.from(Map.of("a", List.of(1, 2), "b", List.of(3, 4)))` |

A Java `List` maps to an array, a `Map` maps to an object, and nesting one in the other nests the JSON.

**Round two: placing the value.**

*An undocumented `secretProperty` at the top of the request body.* On the `MessageCreateParams` builder, write `putAdditionalBodyProperty("secretProperty", JsonValue.from("42"))`, and retrieve it afterward through `_additionalBodyProperties()`.

*The same property inside `metadata`.* The nested `Metadata` builder uses a shorter name, `putAdditionalProperty("secretProperty", JsonValue.from("42"))`, paired with `_additionalProperties()`. For security reasons, both methods should see trusted input data only.

*A string where a documented parameter expects a list.* Pass the value straight to that parameter's own builder method:

```java
MessageCreateParams params = MessageCreateParams.builder()
    .maxTokens(1024L)
    .addUserMessage("Hello, Claude")
    .model(Model.CLAUDE_OPUS_5_6)
    .stopSequences(JsonValue.from("STOP"))
    .build();
```

The `stopSequences` line is only an illustration of setting an undocumented or unsupported value. It has no counterpart for `model`, `maxTokens`, or a non-null `thinking` on a Messages request, where the technique doesn't work.